Suppose Claude Code responses seem weaker than expected while you work through Amazon Bedrock or Google Cloud's Agent Platform. One possible reason is that the session is on a fallback model. This can happen when the default model proved unavailable during the startup check, or when the account's access to it was lost mid-session. To see whether that occurred, run `/model` and compare the active model with the one you intended.